**Spotting a rate limit inside a tool result**

Exceeding the rate limit for tool usage shows up within the tool result block that the code execution tool adds to a Claude API response. So do invalid parameters (`invalid_tool_input`) and a temporary outage (`unavailable`). For a Bash call, look at the `content` of the `bash_code_execution_tool_result` and check whether its type is the error type. The rate-limit case is named `too_many_requests`:

```json
{
  "type": "bash_code_execution_tool_result_error",
  "error_code": "too_many_requests"
}
```